# Annotated Commit Log: Keeping a Claude API Service Current

These commits come from a Go service that calls the Claude API. Each note gives the platform change behind the edit.

**Commit 1: "replace retired model IDs."** On June 15, 2026, Anthropic retired Claude Sonnet 4 (`claude-sonnet-4-20250514`) and Claude Opus 4 (`claude-opus-4-20250514`), and every Claude API request naming either ID began to return an error. The commit followed the recommended upgrades: Claude Sonnet 4.6 for the Sonnet route and Claude Opus 4.8 for the Opus route.

**Commit 2: "bump code execution tool version."**

```diff
+ "type": "code_execution_20260120"
```

Go was one of seven SDKs that gained support for this version on June 18, 2026, together with Python, TypeScript, Java, Ruby, PHP and C#. The tool's `type` value selected it, so the commit added no beta header.

**Commit 3: "move Sonnet route to claude-sonnet-5."** Claude Sonnet 5 launched on June 30, 2026. Changing only the model ID broke the route, which led to the next two commits.

**Commit 4: "drop manual thinking budget."**

```diff
- "thinking": {"type": "enabled", "budget_tokens": 8000}
```

This shape is manual extended thinking, in which the caller sets a token budget. Claude Sonnet 4.6 had deprecated it; Claude Sonnet 5 removed it and answered with a 400 error. Nothing was added in its place, because adaptive thinking was on by default on Claude Sonnet 5.

**Commit 5: "remove sampling overrides."** The route had set a custom `temperature`. On Claude Sonnet 5, a non-default value for `temperature`, `top_p` or `top_k` also produced a 400 error, so the author searched for all three parameters and deleted the overrides.